**Environment and transports of plugin-provided MCP servers**

Plugin-provided MCP servers are Model Context Protocol servers that come bundled with a Claude Code plugin. They can access the same environment variables that manually configured servers can. Four transports are supported for them: stdio, SSE, HTTP and WebSocket. Transport support may vary by server, so an individual server does not necessarily work over all four.